**Telling an update which mounted repository to change**

To update a GitHub repository mounted on a Claude Managed Agents (beta) session, you need the identifier of that particular resource. There are two places to find it: the result of creating the session, or a listing fetched with `GET /v1/sessions/{session_id}/resources`. Look for a value in the form `sesrsc_01ABC...`. The field holding it is called `id`, which C# and Go spell `ID`.